A session that was meant to gain a tool can end up with that tool alone. This happens in Claude Managed Agents when the per-session override names only the addition, since a supplied value takes the place of the agent's whole value and is not appended to it. The agent's other tools are absent for that session unless they are repeated in the list. Settings that the request doesn't mention behave differently: they come through unchanged from the referenced agent version. Both rules, inherit when omitted and replace in full when given, apply to every overridable field of `agent_with_overrides`.